**`limit` parameter of Get Artifact Activity**

`limit` is an optional query parameter of the Claude API endpoint `GET /v1/organizations/analytics/artifacts` that sets the maximum number of rows to return. It accepts 1 to 1000 and defaults to 100. It works as the page size only when `group_by[]` multiplies the (`artifact_type`, `is_shared`) cube, since the ungrouped cube is returned in full.

```bash
curl -G https://api.anthropic.com/v1/organizations/analytics/artifacts \
    -H 'anthropic-version: 2026-10-21' \
    -H "Authorization: Bearer $ANTHROPIC_API_KEY" \
    -d 'date=2026-09-01' \
    -d 'group_by[]=user_id' \
    -d 'limit=1000'
```